**Q: Our team has Microsoft 365 Copilot licenses and we'd love to try Claude, but none of us knows where to begin. Who has to do what first?**

Start with your organization's admin. Anthropic's September 24, 2025 announcement said that, to get started with Claude in Microsoft 365 Copilot, an admin can enable access to Anthropic models in the Microsoft 365 admin center. At that launch, Claude in the Researcher agent and in Copilot Studio was offered through Microsoft's Frontier Program to those who opted in. The announcement also noted that Anthropic models are hosted outside Microsoft-managed environments and are subject to Anthropic's Terms and Conditions.